The Claude Admin API, which contains the Rate Limits API, has two eligibility restrictions. Organizations on the claude.ai Team plan can't use it, and an individual Claude Console account can't create an Admin API key. An individual account must first set up an organization on the Organization settings page in the Claude Console, at `platform.claude.com/settings/organization`. A company that has a Claude Console organization can use the Admin API with that organization.